A bot token can reach the MCP server of the Claude Code Discord plugin in three ways. Setting `DISCORD_BOT_TOKEN` in the shell environment is one, and the shell takes precedence over the file. Writing `DISCORD_BOT_TOKEN=...` into `~/.claude/channels/discord/.env` by hand is another. The third has Claude Code write that same file, using the bot token as the argument to `/discord:configure`:

```
/discord:configure MTIz...
```